# Decision guide: which tier does this Claude task fall into?

Claude Academy's example AI use policy for nonprofits on Claude Team or Enterprise sorts work into three tiers. Check a task against them from strictest to loosest.

**Is it not permitted?** Four hard lines bind everyone, and there is no exception process:
- Entering client health or disability records, unless the organization has the HIPAA-ready version of Claude (Enterprise plans only)
- Letting Claude's output be the final decision on a client's eligibility, benefits or services
- Anything that impersonates a real person
- Doing policy-covered work in a personal Claude account or in any other AI tool

**Is it ask-first?** This tier holds legitimate, higher-stakes work that usually only a few people or one team need. Take the use case to the policy owner (the person the policy names for such questions) before starting. The two of you agree on guardrails, and the decision is written down so the next person need not ask again. The list covers:
- Client-identifying information
- Bulk donor exports, wealth screening, or major-gift research on named individuals
- HR and personnel matters: hiring screens, performance write-ups, investigations
- Connecting Claude through a connector to a new system of record (CRM, case management, finance)
- Preparing filings or formal responses to a regulator, auditor or attorney

**Is it encouraged?** Everyday work in the organization's Claude account goes ahead without a conversation. That includes donor and supporter information (names, contact details, giving history), program and client data in aggregate or with identifiers removed, and internal operations such as budgets, spreadsheets, process documentation, planning and translating materials. Two standing rules still apply: a person reviews anything before it leaves the organization, and names and identifiers stay out when the task doesn't need them.

Donor data appears in two tiers. An acknowledgement that uses one donor's giving history is encouraged, while a bulk donor export is ask-first.